**Do I need a plugin before Claude Code can talk to MCP servers?**

*I assumed I'd have to install some kind of adapter or write my own client first. What do I need on the Claude Code side?*

You don't need a separate client, because Claude Code ships with an MCP client built in. MCP stands for Model Context Protocol, and the client is the part that connects to MCP servers, which supply tools, resources or integrations. Your job is to pick or build the servers and register them with Claude Code:

```bash
claude mcp add [server-name] [command-to-start-server]
```

Each server you connect expands what Claude can do inside Claude Code, and this is how developers customize it to fit their own development workflow.